**Q: I've used Fusion for years and my models are clean. Am I right that the `design-space-explore` skill still loads its parametric check every single time, even for me?**

Yes. The skill, part of the Claude for Manufacturing plugin, tells Claude to load `reference/parametric-check.md` at Step 2, and the instruction reads "always, before generating anything". It lists no exception. The check determines whether the parameters you want to vary, such as wall thickness or rib count, actually drive the model's geometry. If they don't, the skill stops and says so instead of generating variants. It calls a base model that isn't properly parametric "the most likely real-world blocker", and the result of the check is recorded in the variant manifest.